**Q: For my Zoom camera overlay I want to put a guest's video beside mine. `drawParticipant` works on anybody in the meeting regardless of mode, right?**

Not in camera mode. In the Zoom Apps SDK Layers API, `drawParticipant` behaves differently depending on the rendering context. In immersive mode, used for Team and Presentation layouts, it can draw any participant. In camera mode, the overlay on the user's own camera feed, it can draw only the current user (self). Showing a guest's video therefore calls for the immersive view. A camera-mode call passes the user's own identifier, here with mirroring turned on (v5.13.5+):

```javascript
await zoomSdk.drawParticipant({
  participantUUID: myUUID,
  x: 0, y: 0,
  width: 1280, height: 720,
  zIndex: 1,
  cameraModeMirroring: true
});
```